A serializer that emits `null` for an unused list can break your reply to a Safety Case, Anthropic's investigation request in Enterprise Frontier Safeguards (beta). The per-message list in a response file is optional but never `null`. When used, it may judge only some messages, each once, and each `item_id` must belong to the case. Entries carry their own `determination`, plus an optional `policy_category` for a `violation`, while the top-level `determination` still rules on the entire case. That list is `verdicts`; an entry clearing one message reads:

```json
{ "item_id": "msg_01XFDUDYJgAACzvnptvVoYEL", "determination": "no_violation" }
```